**Do I escape anything in third-party text?**

*Claude API, tool returns ticket bodies and sometimes source files. Sanitize or not?*

For the ticket bodies, escape angle brackets before the text goes into the tool result. Turn `<` into `&lt;` and `>` into `&gt;`. In Python:

```python
def escape_brackets(text: str) -> str:
    return text.replace("<", "&lt;").replace(">", "&gt;")
```

Leave out this step for text Claude has to see exactly. Source code that Claude edits is the typical case, so return those files unchanged.

Escaping is one way to lower the risk of indirect prompt injection, where an attacker plants instructions in text a tool passes along. It doesn't remove that risk, so keep enforcing approvals for deploys, refunds and payments in your own code.